An old version of an object under `media/` lasts 3 days before deletion, and the same limit holds under `slab/`. An upload abandoned partway through its parts gets a week (7 days) before it is stopped, while an inventory report gets two weeks (14 days) before it expires. Delete markers that are left over are cleared away as well. All four behaviors belong to the lifecycle rules of the S3 bucket in Enterprise Frontier Safeguards customer-owned storage, a beta feature that keeps a workspace's Sealed Safety Data in your own cloud account.